A platform engineer maintains the Helm install of an MCP tunnel in Claude Enterprise for an energy company's reporting tools. During a routine change, setup fails with `this release runs chart 2.x, and this is chart 3.x`. The running release and the chart in his command come from different major versions, and he has to pick one.

**To move to chart 3:** This chart has `tunnel` in its chart address. He follows the Upgrading from research preview procedure and uses a new `values.yaml`.

**To remain on chart 2:** He uses the chart address with `mcp-tunnel` and leaves `tunnel.connectTokenSecret` out of his values.

His install has a custom name, and tunnel commands normally take that name in place of `mcp-tunnel`. The chart 2 address is an exception: it uses `mcp-tunnel` whatever the install is called.